Sofia has a CI step where Claude Code fixes lint errors. Usually it finishes quickly, but now and then it keeps working through step after step on a trivial file, and she wants a bound on that.

By default Claude Code places no limit on agentic turns. The CLI flag `--max-turns` sets one, in print mode (`-p`) only:

```bash
claude -p --max-turns 3 "query"
```

One detail matters if she later feeds in messages with `--input-format stream-json`. When the limit ends a turn and another message is still waiting, that message is not dropped. It stays in the queue and begins a new turn that gets its own limit. In that setup, the number does not cap the total across all the messages she queues.